**Why a revoked OAuth connection may be missing from the activity feed**

An OAuth app stops being able to obtain new tokens through a connection when that connection, the consent it was given, is revoked. The absence of a matching record in the Claude Compliance API results from `GET /v1/compliance/activities` does not prove that the consent still stands, since some revocations go unrecorded. When the app itself or the organization that registered it does the revoking, any record exists solely in the registering organization. Revocations that are logged carry the type `platform_oauth_connection_revoked`.